# Which file does what in a local self-hosted Claude Managed Agents setup

Running self-hosted Claude Managed Agents on the Docker Compose development stack means handling several files from the `compose` directory.

**`.env`** holds the stack's secrets. The `ant` CLI needs the server API key from it, the value of `CMA_SERVER__API_KEY`, rather than the Claude API key. In a terminal that never runs `docker compose up`:

```bash
export ANTHROPIC_BASE_URL=http://127.0.0.1:8400
export ANTHROPIC_API_KEY=$(grep '^CMA_SERVER__API_KEY=' .env | cut -d= -f2)
```

**`quickstart-agent.md`** is a file that you write. It defines an agent, and `ant apply --yes quickstart-agent.md` creates that agent on the server.

```markdown
---
name: Quickstart agent
model: claude-opus-5-6
tools:
  - type: agent_toolset_20260401
---

You are a helpful assistant.
```

An agent made from this file has the built-in tools and does not need to ask you before running them.

**`docker-compose.oidc.yml`** is combined with `docker-compose.yml` to start the mock sign-in provider, which lets you try the server's console. The provider hands an administrator's token to anyone who reaches it, so use it only with throwaway data. With port 8080 free, run this in the `docker compose` terminal:

```bash
export COMPOSE_FILE=docker-compose.yml:docker-compose.oidc.yml
docker compose up --build -d
```

A new `docker compose` terminal does not inherit the `export`, so repeat it there.

**`compose.config.oidc.yaml`** is where server settings are edited while the stack runs with the mock provider. Leave **`compose.config.yaml`** alone in that case, and run `docker compose restart cma-server` after the edit.